An equity research analyst named Tomás covers retailers and cares mostly about margins this quarter. His requests to Claude give only a company name, so the drafts spend space on topics that he then deletes by hand.

Tomás works with Claude for Financial Services Skills, a research preview for Claude for Financial Services users admitted from a waitlist. One of them, Earnings Analysis, creates earnings update reports on quarterly results for companies already under coverage. The recommended practice with any of these Skills is to provide context. Relevant details worth sharing include the industry, the time period, and the specific metrics that the work should focus on. His next prompt carries all three:

```
Create an earnings update for Company XYZ, a retailer, covering the most recent quarter. Focus on margins.
```

He doesn't need to invoke the Skill explicitly, because Claude determines from the request when it is needed.